**Commands in a Claude plugin**

Commands are named actions in a Claude plugin that people run themselves. They are an optional piece, so a plugin is complete without them. A command for a weekly report looks like this:

```
/your-plugin:weekly-report
```

Commands suit tasks that people start deliberately by name, as opposed to tasks they describe to Claude in their own words.